A freelance developer has moved a client's help desk from Opus 4.8 to Opus 5.5 and suspects that instructions written for the older model are still wasting money. The `prompt-audit` command of the claude-api skill checks for such leftover instructions, which Anthropic calls anti-patterns. He runs it in Claude Code from his working directory:

```
/claude-api prompt-audit
```

Anthropic measured the effect in its article "Reducing cost and improving performance with Claude Platform." On a customer support benchmark, six prompts each carried one planted anti-pattern, and the audit was run once per prompt. It removed the anti-patterns and cut cost by an additional 9%, on top of the roughly 18% saved by switching to Opus 5.5. The saving came from eliminating extra tool calls and duplicated reasoning. Accuracy on Opus 5.5 also rose by around 2 percentage points.